**Q: Doubling the output cap from 64,000 to 128,000 tokens has to solve more coding tasks, doesn't it?**

Anthropic's data shows little or no gain from it. On its internal repository-task benchmark (about 130 tasks, plain API agent loop), Claude Fable 5.2 at `high` solved 77.4% at a 64,000-token output cap and 78.2% at 128,000. Claude Opus 5.5 at `medium` solved 75.6% at 64,000 and 68.9% at 128,000.

Don't read the Opus 5.5 drop as harm from the larger limit. None of its attempts was cut off at either cap, so the cap doesn't explain the difference. All four figures are single runs, and the two models were scored by different versions of the grading code.